**Q: I never entered a password linking the Claude Code CLI to my JetBrains IDE. How does the plugin authenticate the CLI, and where is the secret kept?**

The link uses a generated token. Every time the IDE starts, a fresh random auth token is created for the plugin's local MCP server, `ide`, and written to a lock file named after the server's port:

```text
~/.claude/ide/<port>.lock
```

If the `CLAUDE_CONFIG_DIR` environment variable is set, the lock file goes in `$CLAUDE_CONFIG_DIR/ide/` instead. To connect, the Claude Code CLI must present the token in the `X-Claude-Code-Ide-Authorization` header. Restarting the IDE produces a new token.